A father's daughter has played piano for about three years, and her teacher has suggested reading some unfamiliar music at home every week. He does not play himself, so he cannot write anything for her or show her how a passage should sound.

The `piano-exercises` skill, part of the Sight Reading plugin for Claude, addresses both gaps. It writes new piano sight-reading exercises at a chosen level from 1 to 6, and that scale spans first lessons to about four years of playing. Three years of study falls inside the range, so he can pick a level for her, with her teacher's advice if he wants it. The skill makes two things: a PDF to print, which goes on the piano, and a page that plays the exercises aloud, which lets her hear the music that he cannot demonstrate.